A contractor has been handed a key that the client generated in the AWS Console, but no AWS profile or role. He wants to use Claude from his terminal with that key alone.

The `ant` CLI, the official Claude Platform command-line tool, accepts such a key for Claude Platform on AWS in place of AWS credentials. He either sets `ANTHROPIC_AWS_API_KEY` or pipes the key to the `--aws-api-key-stdin` flag, which reads it from standard input.

One restriction matters: the key is valid only in the region where it was generated, so his region setting has to match. For a key created in `us-east-1`:

```sh
export AWS_REGION=us-east-1
export ANTHROPIC_AWS_WORKSPACE_ID=wrkspc_...
export ANTHROPIC_AWS_API_KEY=...
ant models list
```

`ANTHROPIC_API_KEY` is a different variable, and it takes precedence over the AWS settings when set.